Tom, a production engineer at a furniture maker, has learned that a hinge is being replaced by a newer part. The old hinge appears in the component lists of dozens of cabinets, and editing them one at a time would take his afternoon.

The company uses Katana Cloud Inventory, inventory management software for product businesses. According to its listing in the Claude marketplace, Katana in Claude can change things in bulk. The listing gives three examples: restructuring a catalog, swapping a component in every BOM, and posting a stocktake's adjustments in one go. A BOM is a bill of materials, the list of parts that go into a product, so the second example is Tom's case. The third would suit his warehouse colleague, who has just finished a stocktake (a physical count of stock) and has many corrections to enter.